Someone looking for the tracker schema, briefing templates, cross-functional questions or detailed EOR (employer of record) vs. entity framework used in Anthropic's employment-legal plugin will not find them in the `expansion-kickoff` skill, which starts international expansion projects. That skill, from the claude-for-legal repository, closes with a note that this material lives elsewhere and should be loaded before any substantive work begins. The place it names is the `international-expansion` reference skill.